**`workflow_run.status_running` and the cause of the pause**

`workflow_run.status_running` is what a Claude Managed Agents (beta) session emits, one event per run, for the workflow runs that its budget had paused. The events come when work resumes, after the budget is removed or raised above the consumed list cost (budgets are in cents: "500" means $5). The cause of a run's pause matters. A run that was paused by an interrupt is not resumed by the budget change and remains paused.